**Q: I'm new to administering Claude Desktop on a third-party cloud. When the deletion hold ends and old sessions get cleared, what exactly disappears, and what survives?**

The hold is the Suspend session deletion setting (`sessionRetentionHold`), which stops working on December 17, 2026. According to Anthropic's changelog entry of November 3, 2026, what goes with an idle session depends on its type. Chats are deleted with their files. Cowork tasks are deleted with their uploads and outputs. Code sessions are deleted with their conversation.

Three things stay: uncommitted work in a chosen folder, projects, and memory. The deletion of the idle sessions that the setting kept is permanent, and it happens if an admin who uses the setting does not act before 12 pm PT on December 17, 2026.